Stopping zero data retention (ZDR), taking the eligibility mark off, and serving the end customer as one without Enterprise Frontier Safeguards (EFS) is a platform's response when `programs.efs.status` reads `rejected`. A shorter response, stopping ZDR, applies to a customer whose status used to be `active` and has since changed to `pending`. ZDR customers are tracked in this EFS field because the two share a mark.